Phone verification for Claude accounts is a measure that helps prevent spam and abuse. It takes place when a person first creates an account and receives a code by text message. The phone number collected in this step has a single use, which is account verification, and it is not used for any other purpose.